A backend developer skips the typed methods for one request and sends a raw binary payload through the Claude client's generic POST call. On `0.x` of the Anthropic Python SDK it worked but printed a deprecation warning that he kept ignoring. Now he is upgrading to version 1.

In version 1, the low-level request methods `client.get`, `client.post`, `client.put`, `client.patch` and `client.delete` always JSON-serialise whatever is passed as `body=`. Raw payloads belong in `content=`:

```python
# Before (0.x)
client.post("/v1/example", body=b"raw payload", cast_to=httpx.Response)

# After (v1)
client.post("/v1/example", content=b"raw payload", cast_to=httpx2.Response)
```

The `cast_to` type changes too, because version 1 is built on `httpx2`, an API-compatible fork of `httpx`. For a large payload he has another option: `content=` also accepts iterators for streaming uploads. He keeps `body=` for data that should be sent as JSON.